Before implementing a call such as `GET /workforce-management/forecasts`, a developer should look up the exact scopes on that operation's page in Zoom API Hub. The reason is that each operation in the Zoom Workforce Management API defines its own scope names, and those names are often granular. The advice appears among the notes of the Workforce Management reference file in the Zoom plugin, which is published in Anthropic's `knowledge-work-plugins` GitHub repository.